Reconnects and device changes in a Unity app using the Zoom Video SDK should be handled as state transitions in their own right. The app should also index what it knows about participants by user/session IDs, and it should reconcile each subscribe or unsubscribe change across its video, audio and share streams. This guidance is the event and state handling check of the Video SDK Unity 5-Minute Preflight Runbook, which is part of the partner-built Zoom plugin for Claude.